**Retiring a cloud environment while sessions are running**

Claude Code cloud sessions that are in progress keep going when their environment is retired, though they can lose access to the API keys saved on it as network secrets. How you retire it depends on whose it is. On Team and Enterprise plans, an Owner handles organization-shared environments in admin settings, on the **Cloud environments** page. For one you created yourself, open it for editing, choose **Archive environment**, and confirm.